A click landed on the wrong button during a nightly run at a freight company, and Tomás, the on-call engineer, wants to know who asked for it. The place to look is the `caller` field on the tool-use block. In the Claude API's beta Messages API, computer toolset blocks such as `BetaComputerLeftClickToolUseBlock` and `BetaComputerMouseMoveToolUseBlock` include this field, typed as `BetaToolUseCaller`. Its description reads: "Which party invoked the tool call: the model directly, or a server tool on its behalf." Those are the two possibilities Tomás needs to tell apart. The field is optional, so his debugging script checks whether `caller` is present on the block before reading it, and it prints the block's `id` and `name` alongside so that he can match the entry to the misplaced click.